**Q: How does an MCP tool say which arguments are mandatory and which are optional with a default?**

Through its `inputSchema`, a JSON Schema that appears with each tool in a Model Context Protocol (MCP) `tools/list` response. It is an object schema with `properties` and a `required` list. This one belongs to an example tool named `weather_current` in protocol version `2026-07-28`:

```json
"inputSchema": {
  "type": "object",
  "properties": {
    "location": {
      "type": "string",
      "description": "City name, address, or coordinates (latitude,longitude)"
    },
    "units": {
      "type": "string",
      "enum": ["metric", "imperial", "kelvin"],
      "description": "Temperature units to use in response",
      "default": "metric"
    }
  },
  "required": ["location"]
}
```

The string `location` is mandatory because it appears in `required`. The string `units` isn't listed there, so it is optional. Its `enum` limits it to three values, and its default is `"metric"`.